Booking time with an attorney can happen inside a Claude conversation, with no need to leave the chat. It makes no difference whether the user began by describing a legal question or by asking Claude to review an uploaded contract, since either path allows a direct booking. The attorneys belong to Rocket Lawyer's network, and the feature comes from the Rocket Lawyer plugin in the Claude marketplace.